**Reviewing a teammate's Python PR. It sends `user.define_outcome` in Claude Managed Agents but never sets a beta header anywhere. Missing something?**

The PR is fine on that point. The SDK attaches the `managed-agents-2026-04-01` beta header automatically to all `client.beta.sessions.*` calls, which covers both `client.beta.sessions.create(...)` and `client.beta.sessions.events.send(...)`. Outcomes, the feature in which a grader scores the agent's work against a rubric and the agent revises it, require no additional header beyond that one. As long as your teammate creates the session and sends the event through those SDK methods, there is no header code to add for outcomes.